`read:compliance_org_data` is usable for reading plugins, connectors, and connector requests through Anthropic's Admin API under one condition: the organization's Compliance API must be on. During any period when the Compliance API is off, keys can't use the scope for those reads. The restriction is temporary, and keys can read the same data again after the Compliance API is re-enabled.